**Q: I want my own interface wrapped around an actual Zoom meeting in the browser. I believe that's the Meeting SDK's Component View rather than the Video SDK. Have I got that right?**

You have, according to the use-case index of `zoom-general`, a skill in the partner-built Zoom plugin in anthropics/knowledge-work-plugins. Its "Custom Meeting UI (Web)" guide (`use-cases/custom-meeting-ui-web.md`) uses the Meeting SDK Component View to build a custom UI around a real Zoom meeting.

The Video SDK appears in two neighboring guides. "Custom Video" helps you decide between the Video SDK and related components for a custom session UX. "Prebuilt Video UI" uses the UI Toolkit to deliver a Video SDK-based UI faster.